**Is there some general trick to the Zoom Windows Meeting SDK, or do I have to learn every feature from scratch?**

There is a general pattern, according to the `zoom-meeting-sdk-windows` skill in the partner-built Zoom plugin for Claude, found in the GitHub repository anthropics/knowledge-work-plugins. The skill gives as its key insight that any of the SDK's 35+ features can be implemented with the same three steps:

1. Get the controller for the feature.
2. Implement its event listener.
3. Register the listener and use the feature.

The skill explains this pattern in `concepts/sdk-architecture-pattern.md`, which it describes as covering how every feature works through a singleton plus observer design.